Merge conflicts are a risk when patching the anthropic-sdk-typescript repository by hand, because a manual patch and a change from the generator may collide. The edits themselves are kept: they persist from one generation to the next. A generator is involved because most of the Anthropic SDK for TypeScript is generated code, as the repository's contributing guide states.